Bug reports from Windows, iPhone and Android users of a remote-inspection product land on one support engineer's desk, each quoting a different number or label from the Zoom SDK. He has to tell real failures from normal states. The Zoom plugin's "SDK Logs & Troubleshooting" reference, in Anthropic's knowledge-work-plugins repository, includes platform-specific entries in its error code table. On Windows, code 8 means the SDK is not authorized, and 100000400 means the meeting join failed. On iOS, `MobileRTCMeetError_Success` means success, even though the name contains the word "Error". On Android, `MEETING_STATUS_INMEETING` means in meeting. Of these four values, the two Windows codes describe problems, while the iOS entry reports success and the Android entry reports a meeting status.